**Smallest JSON payload to prove my ant token works?**

*All I want is a quick "hello" to the Claude Messages API from curl, to see that my `ant` CLI sign-in carries over. I'd rather not build a big request. What short body can I send?*

Three fields make a minimal body: `model` set to `claude-opus-5-6`, `max_tokens` set to 256, and a `messages` array with one user message. Pass it with `-d`:

```bash
curl https://api.anthropic.com/v1/messages \
  -H "Authorization: Bearer $(ant auth print-credentials --access-token)" \
  -H "anthropic-version: 2026-10-21" \
  -H "content-type: application/json" \
  -d '{"model": "claude-opus-5-6", "max_tokens": 256, "messages": [{"role": "user", "content": "hi"}]}'
```

The access token stays out of the body. It travels in the `Authorization` header as a bearer token, printed for the active profile by `ant auth print-credentials --access-token`.